**Q: I was browsing anthropics/claude-cookbooks and found a hiring report for a company called TechStart Inc, full of burn rates and runway numbers. Is that a real company's financial data?**

No. TechStart Inc is a made-up company, and every figure in the report is sample data. The file, `claude_agent_sdk/chief_of_staff_agent/output_reports/hiring_decision.md`, is a sample output report from the chief of staff agent example in the Claude Agent SDK recipes of the claude-cookbooks repository. Titled "Budget Impact Analysis: Hiring 3 Senior Engineers", it works through what hiring three senior engineers would do to the fictional company's budget. It then compares alternative options, assesses risks and closes with a final recommendation. Read it as an illustration of what that agent example produces.